Lucas's team buys Claude through its cloud provider, and he can't find a matching client after a plain `cargo add anthropic`. In Anthropic's Rust SDK (the `anthropic` crate, public beta), each cloud platform's client needs its own Cargo feature:

| Feature | Client |
| --- | --- |
| `vertex` | Vertex AI, in `platforms::vertex` |
| `google-cloud` | Claude Models on Google Cloud, in `platforms::google_cloud` |
| `aws` | Claude Platform on AWS, in `platforms::aws` |
| `bedrock` | Amazon Bedrock clients, in `platforms` |
| `foundry` | Claude in Microsoft Foundry, in `platforms::foundry` |

His team uses Amazon Bedrock, so he runs:

```sh
cargo add anthropic --features bedrock
```

Teams on Google's platforms that already obtain tokens themselves can choose `vertex-no-google-auth` or `google-cloud-no-google-auth`. These work like `vertex` and `google-cloud` but leave out the google-cloud-auth crate, so the program must supply the access tokens.